**Q: We export `ANTHROPIC_ORGANIZATION_ID` and `ANTHROPIC_WORKSPACE_ID` in CI. I assumed those would fill in the Anthropic Terraform provider's arguments so I could drop them from HCL. Is that wrong?**

Yes, that assumption is wrong. The provider takes its `organization_id` and `workspace_id` arguments from the provider block and nowhere else. Those two variables are federation environment variables, and they are part of the credential. The same goes for the `organization_id` and `workspace_id` settings inside a profile file. As an example, the `workspace_id` in a profile says which workspace to sign in to.

Keep the arguments in HCL. On the Claude API, the first is required and the second is optional:

```hcl
provider "anthropic" {
  organization_id = "00000000-0000-0000-0000-000000000000"
  workspace_id    = "wrkspc_00000000000000000000000"
}
```